**How to give Claude a task in voice mode**

Tasks in voice mode let a user on a Pro, Max, Ultra, or Team plan request work such as a presentation by speaking to Claude. They are unavailable on Free and Enterprise plans and in Claude for Apple Watch.

1. Start voice mode in a chat.
2. Say what is needed.
3. Keep talking while Claude works; it describes the results during the conversation.
4. Open the finished work in the same chat.

Tasks count toward usage limits, so the limits may arrive sooner than in a regular voice conversation.